Ask Claude Opus 4.8 to look up a single fact and the reply is usually brief. Ask it for an open-ended analysis and the reply usually runs much longer. The gap comes from the way this model sets response length: it follows its own estimate of how complex the task is, not one standard level of verbosity.